Working out which subagent produced some output is a job for complete messages in the Python Agent SDK, for example `AssistantMessage`. Partial streaming updates, which are switched on with `include_partial_messages=True` in `ClaudeAgentOptions`, don't help here, because the SDK emits them only for the main session. As a result, the `parent_tool_use_id` field on a `StreamEvent`, the class that carries those updates, is `None` every time.

```python
from claude_agent_sdk.types import StreamEvent


def check(message: StreamEvent) -> None:
    print(message.parent_tool_use_id)  # prints None
```